**Handover checklist: inheriting a Claude spend-monitoring service**

You are taking over a service built on the Usage and Cost API, a legacy API supported for Claude Console organizations. Work through these checks in your first week.

- [ ] **List what the service does.** Typical jobs for this API are daily reports of token consumption trends, workspace chargebacks, prompt cache efficiency measurement, threshold alerts on spending, and CSV exports for finance. Detailed implementations are in the Claude Cookbook (platform.claude.com/cookbook).
- [ ] **Confirm that both endpoints are read.** Neither one is complete alone. Code execution appears in `/v1/organizations/cost_report` and is missing from `/v1/organizations/usage_report/messages`; for Priority Tier the situation is reversed.
- [ ] **Ask whether the organization uses Priority Tier.** If it does, any spending alert fed by the cost endpoint omits those costs, which follow a different billing model. The service should query the usage endpoint, filter or group by `service_tier`, and watch the `priority` value.
- [ ] **Inspect the scheduler.** A steady rate of one poll per minute is supported. Faster calls are acceptable only as short bursts, and downloading paginated data is the usual example.
- [ ] **Look for a cache behind every dashboard.** A screen that updates often should read stored results instead of calling the API on each refresh.
- [ ] **Collect unmet reporting requests.** When someone needs a breakdown that the legacy endpoints cannot give, consider the Usage and Cost Analytics API. It is in beta, reports usage and cost with more grouping and filtering dimensions, and is the API recommended for new integrations.